You might want most of your projects in Claude Code Projects (public beta) opened by Claude Duet's **Access all my projects** switch while one project stays closed to the others. On Pro, Max, and Ultra plans, open that project's **Project settings > General** and switch off **Let Claude access this project from elsewhere**. An off state you never set isn't enough, so if it already reads off, toggle it on and back off. The trade-off is that Claude Duet can no longer access that project either.